**Idle, yet unfinished: where the answers belong in a Ruby loop**

A Claude Managed Agents (beta) session can report itself idle while a call is still waiting for your reply, such as a tool call paused for approval. Treating that moment as completion abandons the work. The Ruby loop should go on reading events and respond to every call in the branch for that call's event, for example sending `user.tool_confirmation` from the `:"agent.tool_use"` branch. The marker for this state is the stop reason `requires_action`:

```ruby
waiting_on_client = event.type == :"session.status_idle" &&
                    event.stop_reason.type == :requires_action
```